**Q: Say I'm working in a space that my teammates and some AI agents all share, and I ask an agent to recap what we decided in a meeting. Is that just between me and the agent?**

No. In multiplayer AI, the setup that Claude Academy's course "Building effective human-agent teams" describes as humans and agents working together in a shared space, every human and every agent in that space can see it. The same holds for other everyday requests, such as asking AI to update the calendar. This visibility is the main difference from single-player AI, where each person uses AI alone and information such as a meeting summary can easily stay siloed with whoever asked for it.